**`federation.rules.workspaces.list` and `.add` (Anthropic Python SDK, beta)**

`client.beta.organization.federation.rules.workspaces.list(federation_rule_id, **params)` lists a federation rule's workspaces with a GET request and returns `SyncPageCursor[BetaFederationRuleWorkspace]`. `client.beta.organization.federation.rules.workspaces.add(federation_rule_id, **params)` adds a workspace to the rule with a POST request and returns a `BetaFederationRuleWorkspace`. Both beta methods use /v1/organizations/federation_rules/{federation_rule_id}/workspaces and take the rule's ID as their first argument.

```python
# client is an Anthropic Python SDK client; params holds the request parameters
page = client.beta.organization.federation.rules.workspaces.list(federation_rule_id, **params)
added = client.beta.organization.federation.rules.workspaces.add(federation_rule_id, **params)
```